**Q: I just found the anthropics/financial-services repo. Which plugins does its Skill & Command Reference cover, and does every skill get a slash command?**

The Skill & Command Reference in Anthropic's Claude for Financial Services repository lists four vertical plugins, which are bundles of skills and commands grouped by line of business. They are financial-analysis (core modeling, Excel, deck QC), investment-banking (deal materials and execution), equity-research (coverage and publishing) and private-equity (sourcing through portfolio operations).

Not every skill has a command. Skills are methods that Claude draws on automatically when they are relevant, while slash commands are actions you trigger explicitly. The dcf-model skill maps to `/dcf`, for example, but clean-data-xls and pitch-deck have no slash command at all.